`https://claude.com/contact-sales` is the contact page for the Anthropic sales team, and it is where customers of the Claude API (`api.anthropic.com`) go to request zero data retention, or ZDR, meaning the Legacy ZDR arrangement. Under ZDR, prompts and responses are not stored at rest after the API response is returned, except where needed to comply with law or combat misuse. Enablement is per organization.